**Redacting script output in Claude Code's Code Mode**

To redact what a script outputs in Code Mode, where Claude Code has Claude run scripts that call tools, a UserPromptSubmit hook does not do the job as of version 2.1.328. That release ended the running of such hooks on scripts' output, and it made no exception for managed ones. The hook type to use for this redaction is PostToolUse, together with `updatedToolOutput`.